**`TIME_MATTERS` in the Claude Cookbook latency team**

`TIME_MATTERS` is a one-sentence Python string in the Claude Cookbook notebook "Multi-agent teams under latency pressure and budgets" (published September 18, 2026), which builds a lead agent and parallel helper agents on the Messages API. `run_team` appends the sentence to the lead's task and to every helper's task, but only when `latency_pressure=True`. A latency budget leaves the prompts untouched, because the shared `TeamClock` already holds the budget and shows it on the clock line.

```python
TIME_MATTERS = (
    "\n\nTime matters here: do not spend time that can be avoided, and the earlier a correct "
    "result is obtained, the better."
)
time_matters = TIME_MATTERS if latency_pressure else ""
# lead: task=question + time_matters
```